**Before I flip the switch on leaving the Skills API beta, which response fields should I grep for in our Python code?**

Search for three things when you move Claude Skills API code off the `skills-2025-10-02` header. The Skill's label, `display_title`, becomes `display_name`. The pointer to the newest version, `latest_version`, becomes `latest_version_id`, which holds a version ID such as `"skver_01AbCdEfGhIjKlMnOpQrStUv"` where the beta held an epoch-microsecond string. Finally, find every place that compares `source` to a string. Under the beta it was `"custom"` or `"anthropic"`; without the header it is an object:

```json
{"type": "custom"}
```

A check like `source == "custom"` therefore has to read `source.type` instead. Length rules shift with the rename too: `display_name` allows up to 255 characters and isn't unique, while `display_title` allowed 64 and was unique per workspace.